An open-source maintainer once asked a reviewer to check a dependency list and got back "looks fine," which told him nothing he could test. For his project's port he wants findings that he can trace to the code.

The dependency-map prompt in the Claude Code Migration Kit (`prompts/01-dependency-map.md`) asks its skeptic reviewers for evidence and not a verdict. For each sampled file, a reviewer lists the direct in-repo dependencies from the source code itself and returns rows with file:line evidence. Those rows are diffed against the script-generated map in both directions: edges the script missed, and edges it invented. An edge is one recorded dependency between files. Each discrepancy is then checked against the source line before anyone touches the script, and only a discrepancy confirmed in the source code counts.